When a client first connects to Amara's library-catalog server, she records which protocol version it speaks, what it supports and who it is. Later handlers read that saved record. She is now updating the server and wants to know whether the cache can stay.

Under the Model Context Protocol (MCP) specification 2026-07-28, it can't be the basis for handling requests. Servers MUST NOT depend on earlier requests on the same connection to establish context such as capabilities, protocol version or client identity. The protocol is stateless, so each request brings this metadata along in its `_meta` field, the property MCP uses for attaching metadata to interactions.

Amara should change each handler to read those three things from the `_meta` of the request it is currently processing and drop the per-connection record.